**Why a workflow run paused, and how it resumes**

Background runs that halt partway through a Claude Managed Agents (beta) session may have hit the session's spending cap, which includes what dynamic workflow runs spend. Lifting the cap or increasing it sets those runs going again, unless an interrupt paused them too. The amount is expressed in cents: a value of "500" allows $5. A session that was created without a cap can't be given one afterward. This cap is the session budget, and it is chosen at session creation.